**Proposing an MCP working group directly**

A working group in the Model Context Protocol (MCP) project, which is a group that builds a concrete solution, can be proposed without first going through an interest group. Interest groups identify and discuss problems, and prior discussion in one helps when forming a working group. That discussion is not required, however. A person who has a clear deliverable may propose the working group directly.